A list of source links can be drawn on screen before Claude's cited answer begins to stream, because the Messages API sends web search results ahead of that answer. The stream handler watches `content_block_start` events for a `content_block` of this shape:

```json
{"type": "web_search_tool_result", "tool_use_id": "srvtoolu_xyz789", "content": [{"type": "web_search_result", "title": "Quantum Computing Breakthroughs in 2025", "url": "https://example.com"}]}
```

Each item in `content` supplies a `title` and a `url`, and `tool_use_id` matches the `id` of the search call. The type to match on is `web_search_tool_result`.